**Should I shut off the legacy Claude workspace key first so nobody keeps using it while I set up the new one?**

No, retiring the old key is the final step. When you replace a workspace key with a personal or service account key, the first step is deciding which type you need: personal for a tool only you run, service account for a shared or unattended workload. Next, create the key, scoped to the old key's workspace unless the integration needs several; an organization admin creates a service account key. Then deploy it wherever the integration reads its key. Only after that do you disable the workspace key in the Claude Console, confirm that requests still succeed, and delete it.